**Q: How can I see everything Claude touched in this conversation, in one place?**

Open the VS Code Command Palette (`Cmd+Shift+P` on Mac, `Ctrl+Shift+P` on Windows/Linux) and run **Claude Code: Review Session Changes**. The Claude Code VS Code extension opens a diff tab showing the files Claude edited in the current session, meaning the conversation you're in.

Two limits apply. The tab is read-only, so it's for reading changes and not for adjusting them. It also isn't guaranteed to be complete: it can omit some files, such as those changed only by shell commands. If Claude ran a command that modified a file, that file may be missing from the tab.